**Q: Does the orchestrator write the final spreadsheet in the Statement Auditor managed-agent template?**

No, `flagger` does. In the Statement Auditor template from Anthropic's anthropics/financial-services repository, which audits pre-generated LP statements using three isolated tiers, `flagger` is the Write-holder. It has the `Read`, `Write` and `Edit` tools and no connectors, and it does not touch untrusted documents.

The file that `flagger` produces is the sign-off file, where `<batch>` is a placeholder in the name:

```
./out/signoff-<batch>.xlsx
```

The `reconciler` / Orchestrator tier has `Read`, `Grep`, `Glob` and `Agent`, and the `statement-reader` tier has `Read` and `Grep` only, so `flagger` is the one tier holding `Write` and `Edit`.